To control which settings file a Claude Code plugin command writes to, choose a scope. The three values shared across `claude plugin` subcommands are `user`, `project`, and `local`, and a fourth, `managed`, is also available on `claude plugin update`. The flag that carries the choice is `--scope`.

```bash
claude plugin install formatter@my-marketplace --scope local
```